**Comparison: Three Points Where the vendor-agreement-review Skill Waits for a Person**

The commercial-legal plugin in Anthropic's claude-for-legal repository includes a skill for reviewing vendor contracts. At three points it directs Claude to halt until a human decides.

| | Thin research | Sending for signature | Non-lawyer gate |
|---|---|---|---|
| Trigger | The configured legal research tool returns few or no results for a rule the memo needs | The DocuSign MCP connector is connected and the agreement shows all greens or all issues accepted | The Role under `## Who's using this` in the plugin's CLAUDE.md is Non-lawyer, and an envelope or countersignature routing is next |
| What Claude may do | Report what was found, with the result count and the tool, and list options | Offer to generate the envelope and route signers in escalation-matrix order | Warn that signing binds the company to the whole agreement and ask about attorney review |
| What Claude may not do | Fill the gap from web search or model knowledge without asking | Send anything for signature without explicit instruction | Proceed without an explicit yes |

The first stop is named "No silent supplement." It covers rules such as enforceability of a limitation clause, indemnity scope or governing-law choice. The user picks among four options: broaden the query, try a different research tool, search the web, or flag the point as unverified and stop. Web results carry the tag `[web search — verify]` and should be checked against a primary source before reliance. A lawyer decides whether lower-confidence sources are acceptable.

The second and third stops both concern signature but test different things. One reserves the judgment that a contract is "ready to sign" for the lawyer whenever an envelope is offered. The other applies only to non-lawyer users and asks whether an attorney has reviewed the deal.